# Dynamic workflows in three Claude Cookbook recipes

Dynamic workflows appear in the Claude Cookbook on two products, Claude Managed Agents and the Claude Agent SDK. Three recipes from 2026 show the kinds of jobs they take on.

The earliest is "Orchestrate subagents at scale with dynamic workflows" (July 2026). It starts the workflow from the Agent SDK, and the job is fact-checking: a report is compared with its source documents by subagents running in parallel. Those subagents play two roles, verifier and skeptic.

The two later recipes run on Managed Agents, and both take completed agent sessions as their raw material. "Review your agents' sessions for security issues with Claude" (October 2026) accepts three kinds of input: Managed Agents sessions, Messages API logs and Agent SDK logs. It converts them into transcripts and uses code to flag whatever looks off. Claude then reviews each session inside a Managed Agents dynamic workflow, and the output is a ranked report that quotes its evidence.

"Dreaming with a dynamic workflow" (November 2026) reads finished sessions for a different purpose. The dream, as the recipe calls it, is a workflow that distills past sessions into a memory store organized like a wiki. Later sessions mount that store read-only, and cron can run the workflow every night.

| Recipe | Product running the workflow | Input | Output |
|---|---|---|---|
| Fact-checking (July 2026) | Agent SDK | A report and its source documents | A fact-check of the report |
| Security review (October 2026) | Managed Agents | Session transcripts | A ranked report with quotes |
| Dreaming (November 2026) | Managed Agents | Finished sessions | A wiki-style memory store |